# Recipe: grouping an answer's claims by the search result behind them

Suppose a dashboard should list, under each retrieved document, the parts of Claude's answer that relied on it. The shape of a Claude Messages API response makes this a short loop, provided the request's `search_result` blocks (documents sent with a `source`, a `title` and text blocks) had citations enabled.

An answer from `claude-opus-5-6` that draws on two results comes back as several text blocks. A block that uses a result has its own `citations` array naming that result's `source` and `title`. Connecting text, such as the label "**Available plans:**", sits between them in blocks without citations.

This Python function takes the assistant message as a JSON dictionary:

```python
def group_claims(message):
    groups = {}
    for block in message["content"]:
        for cite in block.get("citations") or []:
            if cite["type"] != "search_result_location":
                continue
            groups.setdefault(cite["search_result_index"], []).append({
                "claim": block["text"],
                "title": cite["title"],
                "evidence": cite["cited_text"],
            })
    return groups
```

The grouping key is `search_result_index`, a 0-based count of all `search_result` blocks in the request, taken in order of appearance across messages and tool results. In a conversation that opens with a pre-fetched "Product Overview" and later receives "Pricing Plans" from a tool, the overview's claims land under key 0 and the pricing claims under key 1. The tool's result does not restart at 0.

The `evidence` value is the complete text of the blocks from `start_block_index` up to, but excluding, `end_block_index`. If each result here has one text block, the range is 0 to 1 and the evidence is the entire block, which may be longer than the claim. A citation's `title` can be null, so the display needs a fallback.